`check_bounding_boxes.py` is a validation script in the pdf skill of Anthropic's anthropics/skills repository. It reads fields.json, the file of label and entry rectangles used to fill a PDF form that has no fillable fields, and looks for two problems. The first is intersecting bounding boxes, which would cause overlapping text. The second is entry boxes that are too small for the specified font size. It is run as:

```
python scripts/check_bounding_boxes.py fields.json
```